A startup founder has just linked Asana, Slack, Notion and Stripe to Claude, and now he is staring at the chat box wondering how to ask Claude to use each one.

Plain language works. Once connectors, the links between Claude and outside tools, are set up, Claude considers them when responding to requests. He can ask things like:

- Project management (Asana, Linear, Jira): "What are my highest priority tasks due this week?"
- Communication (Slack, Gmail): "Draft a reply to the latest message in the #marketing channel."
- Documentation (Notion, Google Drive, Confluence): "Search our documentation for our brand voice guidelines."
- Business tools (Stripe, PayPal, HubSpot): "Show me revenue trends for the past quarter."

Requests that change something, such as creating a new task, depend on what the connector allows and the permissions he granted.